Tomasz maintains a handful of internal Model Context Protocol (MCP) servers for a logistics firm and prefers to run every component on his own machines. He has started writing a token service by hand so that warehouse planners can get in with their corporate login.

AuthPlane can replace that effort. It is a self-hosted authorization server for MCP, and it supports the accepting side of the MCP Enterprise-Managed Authorization extension. In that flow, the company's identity provider issues an ID-JAG (Identity Assertion JWT Authorization Grant), and the MCP client trades it at the authorization server for an access token. AuthPlane accepts ID-JAGs through the JWT bearer grant, which is enabled by default since v0.2.0. Its status is Available: a production release with no pre-release label.

Only the accepting role is documented for AuthPlane, so Tomasz still picks an identity provider that issues ID-JAGs.